**Which account gets the `sub`?**

`sub`, the per-app user identifier in a Sign in with Claude (beta) ID token, is saved on an account after the first sign-in that delivers it. The account is either the one just created or an existing one matched by email address under the `email_verified` rules. After saving it, the app starts its own session for the user. One shortcut is ruled out: the browser being logged in to an account is not, by itself, a reason to store the `sub` there.